**How to bring an existing telemetry destination under Terraform**

An OpenTelemetry destination that already exists in an Anthropic organization can be imported into the `anthropic_telemetry_destination` resource of the Anthropic Terraform provider (public beta). A destination is the OTLP/HTTP endpoint that receives exported spans, together with its request headers, span contents and workspace coverage.

1. Run `terraform init` on a configuration that uses `source = "anthropics/anthropic"`. That is the only official source address. A provider installed from any other address could read your Anthropic credentials.

2. Write a resource block with the two required arguments, `endpoint_url` and `workspaces`. The block below uses example values.

```terraform
resource "anthropic_telemetry_destination" "example_telemetry_destination" {
  endpoint_url = "https://gateway.example.com"
  workspaces   = { all = {} }
}
```

3. Find the destination's unique ID, which has the form `tdst_...`.

4. Run `terraform import` with the resource address and that ID in place of `<destination_id>`. The name `example_telemetry_destination` is only the example resource name from the block above.

```shell
terraform import anthropic_telemetry_destination.example_telemetry_destination '<destination_id>'
```

5. Check the resource's `state` attribute to learn if the destination is receiving deliveries. It has two nested attributes, `enabled` and `disabled`. Because `state` is read-only, it cannot be set in the configuration, and Terraform does not change it.

Header values are write-only and are never returned, so the read-only `header_names` list shows only the names of the registered request headers. Once Terraform manages the destination, a workspace added to or removed from its list outside Terraform shows in the plan, and the apply undoes that change. If the list is managed outside Terraform, set `lifecycle { ignore_changes = [workspaces] }`.